# Assembling the first request for a repeatable desktop task

This Python call starts a computer use run on Claude Opus 5.5, which on the Claude API accepts only the `computer_toolset_20260801` version of the tool. `client` is your Anthropic SDK client and `messages` holds the opening user turn.

```python
response = client.messages.create(
    model="claude-opus-5-5",
    max_tokens=4096,
    system=(
        "End each group of actions with a screenshot "
        "so you can verify the result before continuing."
    ),
    messages=messages,
    tools=[{"type": "computer_toolset_20260801"}],
)
```

**`tools`.** Including the toolset makes the API generate a system prompt specific to computer use. It resembles the regular tool use prompt and tells the model, among other things, that it has "access to a sandboxed computing environment."

**`system`.** Your text is still respected and is built into the combined system prompt. The sentence above asks that every batch action, meaning several calls issued in one turn, finish with a screenshot. Tips about recurring problems, or about tasks you know ahead of time, also go here.

**`messages`.** Define the task tightly and give explicit instructions for each step. Because this task repeats, add example screenshots and tool calls from successful outcomes. Within a user turn's `content` array, put the instruction text ahead of the screenshot image: having the target described before the image is processed improves click accuracy.

**Per-step checking.** Claude Opus 5.5, like other models using the tool, sometimes proceeds as though an action worked without checking. A second prompt counters that:

`After each step, take a screenshot and carefully evaluate if you have achieved the right outcome. State in one sentence what the screenshot shows and whether the step succeeded. If it didn't, try again. Only when you confirm a step was executed correctly should you move on to the next one.`